Gate 1 for adopting a change in a Claude cost-reduction search is the quality band. It compares the candidate's score on held-out eval cases with the score of the incumbent, the configuration currently in place, and passes only when the candidate lands inside a named band of it. The band has to be stated before running. A prompt edit, effort cut or model swap that passes here must also clear the cost-margin and mechanism gates to be adopted.